Ingrid, a backend developer, wants Claude to summarize how her team names its database migrations. She needs the summary herself right now, so a direct message seems natural. The engineering channel also seems reasonable, because new hires trip over the same convention.

Claude Tag has a simple tiebreaker: when more than one place would fit a request, choose the public channel. Public channels are the default place to work with Claude, so Ingrid posts her request in the engineering channel.

Three benefits explain the default. Colleagues who see the thread can add context, fix a detail or continue the task. A correction Claude saves goes to the channel's notes and helps everyone there. The channel's connected tools, instructions and routines are set up once and serve all members. DMs and private channels remain right for work that is only one person's or only one group's.